The `scope` field appears on two Claude in Slack activities returned by the Claude Compliance API at `GET /v1/compliance/activities`: `slack_workspace_claimed` and `slack_workspace_claim_revoked`. It gives the blast radius of the claim or the revocation, meaning how much of Slack the connection or disconnection covered. The value `workspace` means one Slack workspace. The value `enterprise_grid` means every workspace in a Slack Enterprise Grid organization. The field is optional, and its type is a string or null.